One host, one runner process and one test session are all it takes to see a Claude Code cloud session execute on hardware your organization operates. A terminal on that host covers all runner tasks, while creating the environment, watching its status and routing the session happen on claude.ai. This is the minimal version of a self-hosted environment, a public beta feature for Team and Enterprise plans. Real repositories and internal systems should wait until the organization has hardened the deployment for production by addressing its security posture, egress control, git credentials and orchestration.